Amara leads marketing at a furniture retailer and is weighing two headlines for a spring campaign. A colleague mentions a Claude add-on for getting feedback from customers, and Amara assumes it is meant only for dedicated research staff. She asks whether someone in her role is among the people it was made for.

Marketers are named directly. According to its Claude marketplace listing, the UserTesting plugin is built for four groups: designers, product managers, marketers, and researchers. The listing describes these users as people "who need real customer understanding at AI speed." That phrase is the listing's own description of the intended audience. The plugin lets such users build and launch tests and access customer insights without leaving their tools, so Amara's question about the headlines fits the kind of need that the listing says it serves.